# One setting, two deployments: Docker Compose and Helm compared

A team that runs the Claude Enterprise MCP tunnel stack on Docker Compose in one environment and on Kubernetes in another writes the same `mcp-proxy` fields in different places.

| Task | Docker Compose | Helm |
| --- | --- | --- |
| Set proxy fields | `config/mcp-proxy.yaml` | Under `gateway.config` in `values.yaml` |
| Mount a CA bundle | Read-only bind mount on the `mcp-proxy` service | `gateway.extraVolumes` and `gateway.extraVolumeMounts` |

Argo CD and `kubectl apply` users take the Helm column. They follow the Helm instructions except where the instructions name their own tool.

Consider `upstream.allowed_ips`, the list of IPv4 addresses or ranges that the proxy may connect to. Unset, it covers `10.0.0.0/8`, `172.16.0.0/12` and `192.168.0.0/16`. Once set, it stands in for that entire list. To add a legitimate range, a team therefore writes the narrowest range that covers the new address and repeats every private range that its other servers use.

On Docker Compose, the lines sit at the top level of the file:

```yaml
upstream:
  allowed_ips:
    - 10.0.0.0/8
    - 100.64.12.0/22
```

On Helm, they are indented under `gateway.config`:

```yaml
gateway:
  config:
    upstream:
      allowed_ips:
        - 10.0.0.0/8
        - 100.64.12.0/22
```

In both deployments, the lines are merged into any existing `upstream` key instead of creating a second one. On Helm a duplicate is easy to miss: when `values.yaml` repeats a key, Helm keeps only the last block and prints no warning. Running `helm show values` with the chart address lists all of the chart's values.

Saving the file is not the final step. On a running install, the change has to be applied after the edit.